# Questions and Answers on the Mods Inside Claude Code

**What makes a plugin a mod?**
Its behaviour lives in a hooks module. The module exposes one `register(on, options)` entry, and that entry hooks the engine's events with functions taking `($, e, next)`.

**Which mods ship with Claude Code, and where is their code?**
There are seven: `agents-md`, `diff`, `easel`, `hipaa-default`, `privacy`, `sec-default` and `telemetry`. Their source is the `mods/` folder of the anthropics/claude-code repository, published as it is built into the binary.

**When is `sec-default` seated, and in what position?**
It takes the outermost seat on a machine that has managed settings or a managed-mcp.json, for a Team or Enterprise organization, or wherever the HIPAA mod is on. Where the HIPAA mod is on, `sec-default` sits right behind it.

**How long does that seating last?**
It lasts from then on for the session, unless managed `prependPlugins` says otherwise.

**Which plugins can record analytics through the `telemetry` mod?**
Built-in and official plugins can. The mod, itself built in, hooks the two `$.telemetry` events, `log` and `mark`, so such a plugin can record an event as a first-party analytics row, and rows go out in batches. Rows and marks from other installed plugins are refused.

**What if the engine has no `$.telemetry` noun?**
The `telemetry` mod adds the noun in the `engine.create` fold where the engine has none.

**Does `telemetry` send anything when analytics are disabled?**
No. It sends nothing wherever Claude Code's analytics are off.